**The shape of a forced response: notes for anyone parsing Claude Messages API output**

Code that reads Claude's replies often expects some prose, or a `thinking` block, ahead of any tool call. Forced tool use breaks that expectation. Forcing means setting the `tool_choice` type to `tool` (a tool you name) or `any` (a tool Claude picks), so that Claude calls a tool even when it could answer directly.

Consider this Python SDK request to Claude Opus 5, a model that accepts forced tool use. The tool's definition goes in `tools`, and its name goes in `tool_choice`:

```python
client = anthropic.Anthropic()

tools = [
    {
        "name": "get_weather",
        "description": "Get the current weather in a given location",
        "input_schema": {
            "type": "object",
            "properties": {
                "location": {
                    "type": "string",
                    "description": "The city and state, e.g. San Francisco, CA",
                }
            },
            "required": ["location"],
        },
    }
]

response = client.messages.create(
    model="claude-opus-5",
    max_tokens=1024,
    tools=tools,
    tool_choice={"type": "tool", "name": "get_weather"},
    messages=[{"role": "user", "content": "What's the weather like in San Francisco?"}],
)
```

In Java and PHP the parameter is written `toolChoice`; in C# and Go it is `ToolChoice`.

The reply opens with the `tool_use` block, which is the block that carries the tool call. Two things are absent. First, Claude Opus 5 puts no explanation in front of the call, and asking for one in the prompt doesn't change that. Anthropic's testing suggests that performance doesn't suffer as a result. Second, thinking is skipped, so a parser finds no `thinking` block.

The missing thinking is easy to misread. On models that accept forcing, adaptive thinking can be combined with `tool` or `any` without an error, yet the forced response still has no thinking in it. Manual extended thinking, `thinking: {type: "enabled"}`, behaves differently: paired with either forced type, it returns an error.

Some models, including Claude Opus 5.6 and Claude Sonnet 5.6, reject both forced types with a 400 error, so none of this response shape applies to them.